An `approve(event)` function in a Claude Managed Agents stream loop is application code that the developer writes. It decides whether a tool call that paused for confirmation may proceed, either by asking a person or by applying the application's own rule. When the program runs unattended, it should deny. In this Anthropic Java SDK line, `ask` is `Optional.of(BetaManagedAgentsAgentEvaluatedPermission.ASK)` and `confirm` is the developer's helper that sends the tool confirmation event with the boolean verdict.

```java
if (call.evaluatedPermission().equals(ask)) confirm.accept(call.id(), approve(event));
```